Charts is Solve Intelligence's litigation tool. It builds claim charts, the tables that map each element of a patent claim against earlier inventions or products, for invalidity, infringement and freedom-to-operate work. Attorneys can upload references or Claude can find them, and according to Anthropic's case study a first-pass chart comes back in minutes. Every conclusion links to its source through a clickable citation, so the attorney checks the reasoning rather than redoing it.